A dialysis center's chair scheduler, which falls under HIPAA, keeps rejecting Claude's bookings when the chair number comes through as text. The developer has written a retry loop around the function and would like the API to enforce types instead, but assumes that option is closed to health workloads.

It is open. Strict tool use, enabled by setting `strict: true` on a tool definition, makes Claude's tool inputs follow the tool's JSON Schema, and it is HIPAA eligible. One condition comes with that eligibility: protected health information (PHI) must not appear anywhere in the tool schema definitions. Compiled schemas are cached apart from message content and lack the PHI protections that prompts and responses receive. The scheduler can therefore mark its tool strict, describe only generic fields such as `chair` and `session_date` in `input_schema`, and let patient details travel in the messages.